**Producing a coverage badge for the Browser Use Demo**

A coverage badge saved as `coverage.svg` is the last product of a three-command sequence. Before `coverage-badge` creates it, the dependencies are installed with extras and pytest measures coverage of `browser_tools_api_demo`, passing `--cov-report` twice:

```bash
pip install -e ".[test]"
pytest tests/ --cov=browser_tools_api_demo --cov-report=xml --cov-report=term
coverage-badge -o coverage.svg
```

This sequence is the continuous integration recipe in the test README of the Browser Use Demo, part of Anthropic's claude-quickstarts repository.